**Q: I'm picking a Claude model for an everyday assistant that does a lot of searching. What was Claude Sonnet 4.6 built for?**

Claude Sonnet 4.6 fits that description well. Anthropic launched it on February 17, 2026 as a balanced model that combines speed and intelligence for everyday tasks. The launch highlighted improved agentic search performance, with the model consuming fewer tokens while doing that work.

Two capabilities came with it. Claude Sonnet 4.6 supports extended thinking, and it supports a 1M token context window. That context window was in beta at launch. On March 13, 2026 it left beta for Claude Sonnet 4.6 at standard pricing, so requests over 200k tokens work automatically with no beta header.